Business owners seldom ask for a saved report by its exact title, so a request has to be read for what it means. Someone wanting the report whose primary metric is sales may say "my sales report," and someone wanting the most recently run report may say "same as last time." A report with a Monday cadence becomes "the Monday numbers." The sole weekly report becomes "run the weekly one," though several weekly reports call for asking which. Matching on intent in this way is what Anthropic's small-business plugin asks of Claude in its report-builder skill.